Two kinds of grading are applied to the agent-generated decks in Anthropic's Code with Claude workshop on evals for a slide-making agent. One is programmatic checks, and the other is an LLM judge, a language model that assesses the output. Grading just the `technology` task takes `npm run eval -- technology`, and grading the full set of tasks takes `npm run eval -- --all`. The workshop that works this way is Eval-Driven Agent Development.